# Design note: keeping a cron-driven agent independent of its host

A scheduled job built on the Python Claude Agent SDK should behave on the cron host as it did on the developer's laptop. The Claude Cookbook's scheduled repository reviewer fixes four things in `ClaudeAgentOptions` that could otherwise vary.

```python
cwd=str(repo),
permission_mode="dontAsk",
model="claude-sonnet-5",
strict_mcp_config=True,
setting_sources=[],
```

**Model.** When `model` is omitted, the SDK falls back to the environment's default model, and that default can change over time. Naming `claude-sonnet-5` keeps the job's cost and review behavior steady until someone deliberately edits the pin.

**MCP servers.** MCP servers configured on the machine or account attach to a session unless `strict_mcp_config=True` is set, and their tool definitions then enter every request. With the flag on, the session gets only the servers that the options declare. The reviewer declares none.

**Filesystem settings.** An empty `setting_sources` list keeps the run off the machine's filesystem settings. It has a second effect here. The working directory is the repository under review, and that repository may hold its own `.claude/settings.json` and `CLAUDE.md`. The empty list leaves both out of the session, so a repository you don't control cannot configure its own reviewer.

**Permission decisions.** Two modes run without routine prompts. `auto` hands each call to a model classifier, which approves or denies it at runtime. `dontAsk` never prompts and refuses whatever was not pre-approved. The design uses `dontAsk` because the set of permitted calls then stays fixed to the allow rules written in `allowed_tools`.